**Q: What's the import path for LlamaIndex's Claude vision class? I assumed it lived in `llama_index.core` with the reader.**

It isn't imported from `llama_index.core`. In the Claude Cookbook's "Multi-modal" notebook from March 8, 2024, the class is named `AnthropicMultiModal` and comes from the `llama_index.multi_modal_llms.anthropic` module. The Python import and instantiation look like this:

```python
from llama_index.multi_modal_llms.anthropic import AnthropicMultiModal

anthropic_mm_llm = AnthropicMultiModal(max_tokens=300)
```

The resulting `anthropic_mm_llm` object is the multi-modal LLM, meaning it takes images as well as text. The only argument the notebook passes is `max_tokens=300`. Before this step, the notebook installs `llama-index-multi-modal-llms-anthropic` and sets the `ANTHROPIC_API_KEY` environment variable. `SimpleDirectoryReader`, the file loader you are thinking of, is the one imported from `llama_index.core`.